**A colleague told me the Revolut X plugin for Claude has about ten tools and nothing for transactions or sub-accounts. Is that accurate?**

Your colleague is off on both points. The Revolut X plugin's listing in the Claude marketplace names 15 tools in total. Transactions are covered by two of them, `revx_get_transactions` and `revx_get_transaction`, whose names differ only by the final "s". Sub-accounts have `revx_get_sub_accounts`, and there is also `revx_get_trading_volume`. The other eleven tools deal with balances, orders and market data, with names such as `revx_get_balances`, `revx_get_order` and `revx_get_tickers`. None of the 15 places, replaces or cancels an order.